**Q: I already manage access to dozens of tools. Does Claude's centrally managed connector authorization give me yet another thing to watch?**

Anthropic says it does not. Enterprise-managed authorization folds access management for MCP (Model Context Protocol) connectors into the same workflow that governs the rest of your stack. The pattern has three parts: provision once, scope by group, and manage revocation through the identity provider (IdP). Since access runs through the IdP you already trust, Anthropic's position is that connectors fall under the same security and access controls as everything else and do not form a separate surface to monitor.